**Do I have to write the tool use loop myself in Go?**

*Q: I've been hand-rolling the call, run tool, send result cycle against the Claude API in Go. Does the SDK still leave that to me?*

It doesn't. The Anthropic Go SDK provides `BetaToolRunner`, a tool runner that handles the tool use conversation loop automatically. You define tools with the `toolrunner` package, create a runner through `client.Beta.Messages.NewToolRunner`, and call `RunToCompletion` to continue until Claude produces a final response.

The runner is in beta, and it is recommended over a manual loop. Writing your own loop remains the right choice when a tool call needs a person's approval first, or when you want custom logging or conditional execution.